The alpha upgrade path applies to Claude Enterprise MCP tunnels on a `3.0.0-alpha` release of the chart. It leaves the tunnel's ID, domain, and connectors unchanged, although the upgrade can cut long calls. Alpha releases use different values and image names, so the steps come from the Anthropic account team. Contact the team before creating a token or running the upgrade.